Rafael administers Claude for a marketing agency. Some staff use Claude Code in a terminal, while others add plugin catalogs from git repositories on the claude.ai website. He wants one list of permitted catalogs to cover both groups.

The place to set it is the claude.ai admin console. The key is `strictKnownMarketplaces`, the managed-only allowlist of plugin marketplace sources that users can add and install from. When it is set in the admin console, claude.ai also applies it whenever anyone in the organization adds a marketplace from a git repository on claude.ai. Claude Code enforces the list on marketplace add and on plugin install, update, refresh, and auto-update.

A value that allows one repository looks like this:

```json
{
  "strictKnownMarketplaces": [
    { "source": "github", "repo": "acme-corp/approved-plugins" }
  ]
}
```

The claude.ai check is tied to setting the key in the admin console.